Ahead of a hiring wave, Kofi adds more copies of the server that handles Claude Code sign-ins at his fintech startup. A new copy logs `sorry, too many clients already` as it boots, and the copies already running start printing warnings.

Each replica of Claude apps gateway asks PostgreSQL for connections. Two PostgreSQL messages, `remaining connection slots are reserved` and `sorry, too many clients already`, mean the replicas together want more connections than the database has left for the gateway, so PostgreSQL refuses the extra ones. Either message can appear in a running replica's `postgres connection closed` warnings or in a new replica's boot log.

Kofi's fix is to size the gateway's connection pool so that the total across all replicas fits within the connections the database has left for it.